The evaluator-optimizer pattern in Anthropic's "Building Effective AI Agents" guide works through structured feedback loops between two roles. The generator creates initial responses and incorporates feedback to make successive improvements. The evaluator assesses the content against predefined criteria and provides actionable guidance. The guide compares the relationship to collaboration between a writer and an editor, where specific suggestions are worked into revised drafts.